`claude_code_self_hosted_orchestrator_scm_connector_connected` shows the state of the SCM connector's WebSocket on the Claude Code self-hosted orchestrator: `1` when it is open, `0` while it is dialing or backing off. `claude_code_self_hosted_orchestrator_scm_connector_requests_forwarded_total` is the cumulative number of HTTP requests proxied to the configured SCM host since process start. Both series are absent when `--scm-connector-host` isn't set. The orchestrator is the optional process that starts runners as sessions queue, and self-hosted environments are in public beta on Team and Enterprise plans.